**Does every notebook in Anthropic's claude-cookbooks repo have to end with a conclusion, or will the audit skill let that slide?**

The cookbook-audit skill, which lives at `.claude/skills/cookbook-audit/SKILL.md` in Anthropic's claude-cookbooks GitHub repository and guides Claude through reviewing a notebook against a rubric, labels the Conclusion section "Recommended". That is a softer label than the other three numbered sections get. The Introduction, the Prerequisites & Setup section and the Main Content are each marked "Required". So of the four numbered parts in the skill's structural requirements, the conclusion is the only one that is recommended instead of required.